**Fine-grained tool calling**

Fine-grained tool calling is a Claude API option that does one main thing: it disables JSON validation of tool arguments on the API side. With streaming on, chunks are delivered as soon as Claude generates them, there are no buffering delays between top-level keys, and the result is more traditional streaming behavior. The critical consequence is that nothing on the API side validates the JSON, so the application's own code must handle invalid JSON.